A dental practice coordinator learns that a colleague is going on leave, and a pile of last week's follow-ups is still overdue in GoHighLevel. Editing each one by hand would take the morning.

Task Manager for GoHighLevel, a plugin in the Claude marketplace, includes the move-tasks skill for this job. It changes the date, owner or text of GoHighLevel tasks, whether one or many. Its description gives two examples that match her case: moving everything overdue to Monday and handing over the tasks of a colleague. The skill shows the old and new values first, so she can check each change, and it makes the change only after her approval.